**Personalized pre-briefs with Claude Cowork**

Claude Cowork already holds the quarter's full context after building a board deck, so it can draft a targeted Slack message for each board member before the meeting. Claude Academy's follow-up prompt assigns revenue reconciliation and Apex partnership economics to the CFO, consolidation impact and engineering velocity to the product lead, and the churn story and NPS data to the customer advocate. It asks Claude to personalize each message and not just cut the same deck three ways.